A person who signs in to Claude for Government, sees their account, and yet can't send Claude any messages fits the description of a user without a seat tier. The seat tier is what determines the models available to someone and how much they may use them. Administrative reach comes from a different attribute: what a user is allowed to manage is set by their role.